**Can Claude Code track down what's breaking my thinking blocks?**

*Newish developer here. Claude Fable 5.2 on the Claude API says a thinking block "is bound to a different conversation", and I can't tell where my app alters anything.*

Yes, there's a command for it. The error means preserved thinking's prefix check found that content before a thinking block changed after Claude produced it. To locate where your code makes that change, first update Claude Code:

```text
claude update
```

Then open Claude Code in the repository that holds your code and run:

```text
/claude-api preserved-thinking-migration
```

You can also look by hand. Read the full 400 message either way, because it can name what changed. After finding the change, stop making it and send updates at the end of the conversation.